**Q: Older models are usually the budget pick, so I've stayed on Claude Sonnet 4.6 to save money. Sound reasoning?**

In this case the base prices point the other way. The legacy Claude Sonnet 4.6 costs $3 for input and $15 for output per million tokens, while the current Claude Sonnet 5.6 costs $2 and $10. Per token, you are paying more by staying.

The rest of the current lineup, as input / output per million tokens:

- Claude Fable 5.2: $8 / $40
- Claude Opus 5.6: $4 / $20
- Claude Haiku 5.5: from $0.10 / $0.50

Only Fable 5.2 and Opus 5.6 have higher base rates than Sonnet 4.6. The Haiku 5.5 figures are starting prices, and all of these are base rates before Batch API or prompt caching adjustments.